Before reading the ID of a newly created Claude Managed Agents environment, Go code checks the error that came back with it. Once `err` is nil, `environment.ID` holds a value of the form `env_...`.

```go
if err != nil {
    panic(err)
}
fmt.Println(environment.ID)
```

The pair `environment, err` results from passing a context, for example `context.Background()`, together with an `anthropic.BetaEnvironmentNewParams` whose `Name` and `Config` are set. The Anthropic Go SDK method that takes them is `client.Beta.Environments.New`.